Nadia is about to share her data-cleaning instructions for AI agents with other teams. To state the terms of reuse, she started pasting several pages of legal text into the top of the file, and the header is now longer than the instructions.

The Agent Skills format has a tidier place for this: the optional `license` field in the `SKILL.md` frontmatter, which specifies the license applied to the skill. The recommendation is to keep it short, giving either a license name or the name of a license file bundled with the skill. For a standard license, the name alone works:

```yaml
license: Apache-2.0
```

For her company's own terms, Nadia moves the legal text into a bundled file and points to it:

```yaml
license: Proprietary. LICENSE.txt has complete terms
```